**Private individuals and third parties: whom two sample categories protect**

Private individuals are the people covered by one of Anthropic's example moderation definitions for Claude, and the content in question is sensitive, personal information about them. That category is called `Privacy`. Third parties are the rights holders in another definition, which applies when content violates their intellectual property rights and goes by the name `Intellectual Property`. Each name travels with its definition in the prompt sent to the Claude API, so Claude is told these boundaries when it assesses a user's message.